**Small enough to store, too big to read**

A site-reliability engineer wants Claude to find the cause of an outage in a week of server logs. The plain text file is nearly 500 MB and uploads without complaint. The question that references it fails with a 400 error.

Two separate limits are involved. The Files API accepts files up to 500 MB each. A Messages request is bound by the context window, the amount of content the model can take in for one request. When a referenced file is larger than the context window, the `/v1/messages` request returns a 400 error, even though the upload succeeded.

The engineer can extract the hours around the outage into a smaller file. Stored files can't be modified, so the excerpt is uploaded as a new file and its own `file_id` goes into the request.